**Troubleshooting: unexpected field values in Claude Compliance API activities**

These entries concern activities returned by `GET /v1/compliance/activities`, the Claude Compliance API's activity feed.

**A `storage_bucket` update shows identical before and after values.**
In `platform_google_managed_project_data_controls_updated`, an `updates` item of type `storage_bucket` means that the region's configured Cloud Storage bucket changed. `previous_value` and `current_value` hold the numbers of the Google Cloud projects containing the old and new buckets. When one project holds both buckets, the two numbers are equal even though the bucket did change.

**An `updates` item has no `previous_value` or no `current_value`.**
Both fields are optional in that activity. `previous_value` is absent when the region had no value before the change, and `current_value` is absent when the region has none after it. The item still has its `type` (`cmek_external_key_id`, `storage_bucket` or `unspecified`) and a `region` code such as `us`.

**A file upload has no `session_id`.**
`platform_file_uploaded`, logged for `POST /v1/files`, always has `file_id`. Its `session_id` is the tagged session ID for agent-api only, and it may be missing or `null`.

**A new memory shows a different workspace from the one its store was created in.**
The `workspace_id` on `platform_memory_created` is the workspace to which the request was scoped. Organization-scoped credentials yield the organization's default workspace. For an account-scoped memory store, that workspace may differ from the one where the store was created.

**A store is logged as deleted, and it is unclear whether content removal has finished.**
`platform_memory_store_deleted` records the deletion of the agent memory store named in `memory_store_id`. Content removal may finish asynchronously when the store is very large.